Catching an unclear explanation is best done before standing in front of the audience. A presenter can speak their main findings aloud just as they plan to deliver them, have the speech transcribed, and ask Claude to comment on clarity, overlooked nuances and what to stress. The feature that supports this kind of rehearsal is Claude's voice mode, used on a mobile device.